**Q: I have a file ID and want that file inside the container for my Claude Messages API request. How do I get it there, and where does it end up?**

Add a content block with `type: "container_upload"` and the `file_id` to your message. This block represents a file to be uploaded to the container, and files uploaded this way are available in the container's input directory. The block also accepts an optional `cache_control`.

```json
{
  "role": "user",
  "content": [
    {"type": "container_upload", "file_id": "<file id>"}
  ]
}
```

The message goes in the `messages` array of `POST /v1/messages`.